**Q: Nothing got opened or downloaded during a browser call. Do I send `state_changes: []`?**

No, leave the field out. In the Claude API's beta Messages endpoint, a `browser_state` block (the report of your browser's state inside a `tool_result`) expresses "nothing to report" by omitting `state_changes`, never by sending an empty list. When the array is present, it must contain between 1 and 200 items.

Those items cover what happened during the call: tabs that were opened, and file downloads that started, completed, or failed. A cancelled download is reported as a failed one.

A block for a call with no side effects, in a browser with no open tabs, looks like this:

```json
{"type": "browser_state", "tabs": []}
```

The empty array is fine for `tabs`, which may be empty.